**Handing failed checks and merging over to Claude**

When a continuous integration (CI) check fails on a GitHub pull request, a user of Claude Code on desktop can have Claude try to repair the failure automatically as soon as it is detected. The option to enable for that is auto-fix. A second need, merging the pull request only after every check has passed, is covered by another option under which Claude attempts the merge at that point; its name is auto-merge. Anthropic released both on February 20, 2026.